**I've had Model Improvement enabled on my Claude Max account for a while. If I turn it off now, does that only protect future chats, or the earlier ones too?**

Both are covered for future training. Model Improvement is the setting that lets Anthropic use your chats or coding sessions to improve Claude. When a Claude Free, Pro or Max user turns it off, Anthropic will not use either previous or new chats or coding sessions for future model training. The change does not pull data back out of work that has already started or finished. Your data will still be included in model training runs that are already in progress, and in models that have already been trained.